**Surely two Compose projects launched from one directory end up on the same network? I'm planning a no-gap edit to a Claude Enterprise MCP tunnel and counting on that.**

They don't. In the no-gap method, where a second Docker Compose project starts before the first one stops, the new project gets its own Docker network even though it uses the same directory. That is why one of the method's four conditions is that your MCP servers don't use the first project's Docker network.

If yours do use it, the method is unavailable. Run the standard deploy from the deployment directory instead, and expect a gap in new requests:

```bash
docker compose stop tunnel-client &&
  docker compose up -d --force-recreate mcp-proxy tunnel-client &&
  sleep 5 && docker compose logs mcp-proxy
```